One point over the floor: that is the margin a cheaper Claude configuration achieved on the eval for a spreadsheet-formula helper. Repeats of the baseline vary by more than that, and the developer is about to record the result as the new best.

An eval-driven cost search over model tiers and effort levels holds back that promotion. The incumbent is the passing cell whose cost, c*, decides which other cells get pruned. Promotion needs n >= 2 near the quality floor. Any cell about to become the incumbent whose margin over the floor is inside the noise bar, the measure of run-to-run variation taken from baseline repeats, gets a second run before c* moves.

For the formula helper, the developer reruns the identical model and effort and leaves c* where it is until that second result is in.